**Worked example: matching three requests to Anrok plugin tools**

The Anrok plugin in the Claude marketplace lets Claude act on Anrok tax data as well as read it. Its listing names four actions: create a transaction, add a customer, upload a certificate, or map a new product to the right tax category. Suppose a user who has connected the plugin asks Claude for the last three of these. Each request corresponds to a group of the plugin's tools, the named operations that Claude can call.

*Request 1: "Add this new customer to Anrok."* The plugin has three customer tools: `create_customer`, `get_customer` and `list_customers`. By name, `create_customer` fits the request, while the other two are for looking customers up.

*Request 2: "Upload this customer's exemption certificate."* Certificates have five tools: `create_certificate`, `create_certificate_request`, `get_certificate`, `list_certificates` and `archive_certificate`. Two of them start with `create_`, and they are separate tools: one is named for a certificate and the other for a certificate request. This group also holds the plugin's only `archive_` tool.

*Request 3: "Map our new product to the right tax category."* Five product tools are available: `create_product`, `get_product`, `list_products`, `list_product_id_mappings` and `list_product_tax_categories`. The names in this group refer to products themselves, to product ID mappings and to product tax categories, and `create_product` is the only one of the five with a `create_` prefix.

Together the customer, certificate and product groups account for 13 of the 24 tools in the Anrok plugin.